**A checklist for when one teammate can upload files and another can't**

Two mobile developers use the same ticketing integration from claude.ai. Aiko asks Claude Code to attach a crash log from her laptop and it works. Ben makes the same request and the file isn't sent.

Sending local files this way uses file transfers to connectors, a beta feature of Claude Code; a connector is an MCP server connected through claude.ai. Ben should compare his setup with the session, version and settings requirements:

- an interactive local session that he starts in the terminal or VS Code
- Claude Code v2.1.333 or later
- feature-flag fetching turned on
- Code Mode turned off
- no custom `ANTHROPIC_BASE_URL` value

All five must hold. The connector also has to be added in claude.ai from the Anthropic Directory, the file can be at most 499 MiB, and Team and Enterprise plans need an Owner to enable **File uploads to connectors**.